An install, in Claude Enterprise MCP tunnels, is the tunnel stack running on one cluster or host, and one tunnel can have several. While at least one other install remains, you can remove a single install on its own. The tunnel and its connectors stay in place. The last install is the exception: when only one is left, remove the tunnel instead of following the single-install steps.